**Which key should your application send to your own server?**

An application calling a self-hosted Claude Managed Agents server does not send the key from the Claude Console. That Claude API key is for the server's own model calls, and it replaces the `sk-ant-...` placeholder on the `ANTHROPIC_API_KEY` line of `.env`. The application uses the server API key instead, a random value produced by `openssl rand -hex 32` when `.env` is created. Its variable name is `CMA_SERVER__API_KEY`, with two underscores after `SERVER`.